Every autumn, a ski resort switches on a service that turns snow and lift reports into a morning bulletin. It was paused in April 2026 with `claude-opus-4-1-20250805` in its settings, and the developer wants it ready before the season opens.

That setting has to change, because Claude Opus 4.1 went through its whole retirement during the off-season. Anthropic deprecated it on June 5, 2026, notifying developers of the coming shutdown, and retired it on the Claude API on August 5, 2026. A retired model is no longer available, and the Messages API answers requests for it with a 404 `not_found_error`.

Anthropic's recommended replacement for Claude Opus 4.1 is `claude-opus-4-8`. The developer puts that ID in the settings and runs last winter's reports through it to check the bulletins before going live.